**Thinking block signatures on Claude Sonnet 5.5**

A thinking block is the content block that holds Claude's reasoning. On Claude Sonnet 5.5 it carries a signature and is bound to the conversation so far. As a result, every follow-up Messages API request must include the earlier assistant content unchanged, with its `thinking` and `redacted_thinking` blocks. In the Anthropic Python SDK, append the response content to the history as it was received:

```python
full_conversation.append({"role": "assistant", "content": response.content})
```

Here `full_conversation` is the list of messages sent on the next request, and `response` is the previous reply.